**I just joined a legal team that keeps everything in HighQ, and I keep hearing Claude can read from it. What kinds of material can it pull in?**

Through the HighQ plugin, Claude can retrieve data from three kinds of HighQ content: files, folders and iSheets. The plugin's listing on the Claude marketplace gives four examples of what that content might be: a matter tracker, a due diligence review, client documentation and a contract register. If your new team tracks its contracts in a HighQ contract register, for instance, the plugin can bring that data into a Claude workflow.